A ticketing site's team moved its Claude calls behind a small proxy server so that the key stays out of the webpage. The proxy copies each incoming request, headers included, attaches the key, and relays it. The Claude API still handles these calls as if a browser had sent them.

The cause is the `Origin` header, which browsers add. A request forwarded as it is keeps that header, so the Claude API treats it as a browser request. It then needs `anthropic-dangerous-direct-browser-access: true`, and it is subject to the block that some organization and workspace settings place on browser requests.

The proxy should create a new request to the Claude API instead of relaying the original. It reads the customer's question from the incoming call and builds a fresh request with its server-side HTTP client, a kind of client that normally sends no `Origin` header.